Lucía builds internal tools for a chain of bakeries. Her supplier's API expects a token in a request header, and she is unsure whether to give Claude Tag only the token or the word in front of it too.

`BetaClaudeTagBundleCredentialHeaderParam` defines a header for a Claude Tag Bundle credential to send. A Bundle holds credentials for the sessions that use it. The object has two string fields. `name` is an HTTP header name of up to 128 bytes. `value` is the header's whole value, with any scheme, up to 8,192 bytes, so she includes the scheme word:

```json
{
  "name": "Authorization",
  "value": "Bearer sk_..."
}
```

The `value` is never returned. The `BetaClaudeTagBundleCredentialHeader` object, which describes a header a credential sends, has only the header's `name`.